**Our triage bot obeyed text buried in a support ticket. What kind of fix fits?**

*Say a support triage agent on self-hosted Claude Managed Agents gets a high-risk session from risk detection because it followed instructions hidden in a ticket. What would an admin change?*

In that example, the fix is to turn off the tools that the agent doesn't need. Review what the triage agent has enabled and switch off whatever its job doesn't call for.

You can make the change yourself with **Open agent**, or send the prepared prompt to Claude Code using **Open in** under **Fix with Claude Code**. For your own findings, read **What to do** in the expanded finding, which holds the recommended fix. Turning tools off on the agent leaves its existing sessions unchanged, so update or archive those afterward.